**I finished Claude's first MCP server tutorial with the dice tool. I'd like to try adding a UI, but do I need React and webpack and a whole new project for that?**

No new project and no build tooling. Claude's MCP Apps quickstart builds on the server from "Build your first MCP server for Claude" and adds about 50 lines of JavaScript to the same `server.mjs` file. An MCP App is interactive UI that an MCP server renders inside a Claude conversation, and the one you build here belongs to the existing `roll_dice` tool: it draws each die and has a **Roll again** button. The quickstart assumes that you finished the first one and have its server on your machine, so build that server first if you skipped it.